A consultant has three clients in the same month: a brokerage, a clinic and a wholesale furniture seller. Each has a long web form that customers struggle with, and she wonders whether one approach of live agent help was meant for all three. The Form Completion Assistant guide in the partner-built Zoom plugin, found in Anthropic's knowledge-work-plugins repository, names target scenarios in exactly these sectors for the Zoom Cobrowse SDK. Under financial services it lists loan applications, account opening forms, investment questionnaires and insurance claims. Under healthcare it lists patient intake forms, insurance enrollment, medical history questionnaires and telehealth registration. Under e-commerce it lists complex checkout flows, B2B order forms, subscription sign-ups and custom product configurators. The brokerage's investment questionnaire, the clinic's intake form and the seller's B2B order form all appear on that list.